The Claude Agent SDK builds requests for you, as do Claude Code, claude.ai, and Claude Managed Agents. None of them needs a change for the prefix check on Claude Fable 5.2 and Claude Mythos 5.2, which returns a 400 error when content before a thinking block has been edited. The situation differs when your own code assembles Claude API requests. If that code changes the system prompt, tools, or history, test it before switching from Claude Fable 5.1 or Claude Mythos 5.1.